Crop advisories for a farming cooperative are drafted by a Java batch job that runs nightly against Google's own managed offering of Claude. The developer has hardcoded a project and a region, and she edits the code whenever the job moves between test and production.

For Claude Models on Google Cloud (Google managed), the Anthropic Java SDK provides `VertexBackend` in the `com.anthropic:anthropic-java-vertex` dependency, installed next to `anthropic-java` at the same version. `VertexBackend.fromEnv()` removes the hardcoding: it reads the `CLOUD_ML_REGION` and `ANTHROPIC_VERTEX_PROJECT_ID` environment variables and uses Application Default Credentials. Each environment sets its own values, and the code stays the same.

```java
AnthropicClient client = AnthropicOkHttpClient.builder()
    .backend(VertexBackend.fromEnv())
    .build();
```

`VertexBackend.builder()` is the other way to create the backend. The Anthropic managed offering on Google Cloud uses a different class, the beta `GoogleCloudBackend`.